Before writing a chat-ops bot that posts recent Claude events to a team channel, a developer wants a one-line test proving that his credentials can read the organization's event history.

The smallest check is a single-result request to the Activity Feed, the Compliance API endpoint that lists activity across an organization:

```bash
curl --fail-with-body -sS \
  "https://api.anthropic.com/v1/compliance/activities?limit=1" \
  -H "x-api-key: $ANTHROPIC_COMPLIANCE_ACCESS_KEY" \
  -H "anthropic-version: 2026-10-21"
```

The key travels in the `x-api-key` header and needs the `read:compliance_activities` scope. The `anthropic-version` header is `2026-10-21`, and `limit=1` returns just the newest activity.

The setup differs on two platforms. On Claude Models on Google Cloud (Anthropic managed) and on Claude Platform on AWS, the request uses that platform's base URL and credentials instead of a key.